The generated-file endpoints of the Compliance API come in two kinds, one for download and one for metadata. According to the Claude Platform release notes of December 28, 2026, both accepted every ID listed in a chat message's `generated_files` array. An integration that reads IDs from that array and passes them to either file endpoint can keep working as written, with no change required.